**Q: Opus 5.6 system card URL? Guessing it's `claude-opus-5-6-system-card`.**

That guess leaves out the second model. Anthropic documents Claude Opus 5.6 together with Claude Sonnet 5.6, in a document titled "Claude Opus 5.6 and Sonnet 5.6 System Card". The listed address names both models and includes a `/document/` segment:

https://www.anthropic.com/document/claude-opus-5-6-sonnet-5-6-system-card

A system card is the detailed documentation of a Claude model, and this one is where to read about either of the two. Earlier Opus versions such as Claude Opus 5.5 and Claude Opus 5 each have a card to themselves, which is probably where your pattern came from. For Claude Opus 5.6, use the shared link above.